**Q: Two of our pilot leads have started saving their own skills in Claude Science without being asked. I took that as good news. Is it?**

It is. Anthropic's Claude Science adoption roadmap calls champions saving their own skills a strong signal that a pilot is working. It gives two examples. A bioinformatician takes the lab's internal normalization pipeline and wraps it as a skill, so every future session inherits it. A group lead wraps the lab's LIMS API.

Skills saved this way become the lab's catalog, and they can be shared across the organization. The roadmap lists champions saving custom skills and specialists among the things to expect in the pilot phase.